The founder of a twelve-person design studio has never written a style guide. Everything about how the studio talks lives in proposal templates, chat threads and recorded client calls. She worries that a brand search built around official documents will have nothing to trust.

Brand Voice, Tribe AI's plugin for Claude Cowork, covers this case in its discover-brand skill. When Phase 2 triage produces zero AUTHORITATIVE sources, meaning no official, approved brand documentation, the skill switches to adaptive scoring. The reason is that conversational material, like transcripts, and operational material, like templates, are then the primary brand evidence. The skill tells Claude to make the switch visible by flagging it in the discovery report with this line: "No formal brand guidelines found — scoring adapted to weight conversational and operational sources higher". The founder's templates and calls would be weighted more heavily, and the report would say why.